**If a control doesn't show up in our security posture results from the Claude Compliance API, that means we passed it, right?**

No, a missing control is not a pass. In the `SecurityPostureRetrieveResponse` object returned by `GET /v1/compliance/organizations/{organization_id}/security_posture`, the `controls` field is an array of objects holding the organization's controls, and the array is never empty. A particular control can still have no entry in it. One example is a control about a feature that the organization cannot have. Code that summarizes the results should therefore avoid counting an absent control as passed and should take results only from the entries that are present in `controls`.